masnet-ordenes-de-compra is the purchase-order skill of the Masnet plugin for Claude, a plugin for Chile's public procurement. It looks up Mercado Público purchase orders (órdenes de compra) with Masnet, and it covers two kinds: the orders that the company receives and the orders that an agency (organismo) issues.